**Exporter inside processor inside configuration: console spans for Ruby Claude API clients**

Having each span from the Anthropic Ruby SDK show up as console output takes three nested pieces of OpenTelemetry setup. Innermost is the object that prints. Around it goes a processor, and that processor, holding the exporter, is what the configuration block receives. Run the block before any call whose spans should be traced.

```ruby
OpenTelemetry::SDK.configure do |config|
  config.add_span_processor(
    OpenTelemetry::SDK::Trace::Export::SimpleSpanProcessor.new(
      OpenTelemetry::SDK::Trace::Export::ConsoleSpanExporter.new
    )
  )
end
```

By name, from the inside out, the pieces are `ConsoleSpanExporter`, `SimpleSpanProcessor` and `config.add_span_processor`.